**I'm fairly new to Managed Agents and I'm building a little debugging panel. I'd like to show what one subagent already did, and also watch it live. Is that one call or two?**

Two separate endpoints cover this. Claude Managed Agents (beta) gives each subagent of a multiagent session its own event stream, known as a session thread, and you can read it as history or as a stream.

```
GET /v1/sessions/{session_id}/threads/{thread_id}/events
GET /v1/sessions/{session_id}/threads/{thread_id}/stream
```

The first, ListThreadEvents, returns that thread's past events, paginated, which suits the history view. The second, StreamThreadEvents, streams that one thread via server-sent events (SSE), which suits the live view. Raw HTTP requests need `anthropic-beta: managed-agents-2026-04-01`. In Python or TypeScript, use `client.beta.sessions.threads.events.list` and `client.beta.sessions.threads.events.stream`.